**Q: I always understood that a Claude subscription and the Claude API were entirely separate, and that no plan gave you anything toward API use. Is that true for Max?**

That belief doesn't hold for Max. The Claude Max plan includes monthly credits for the Claude API as one of its benefits. Two other plans share it: monthly API credits come with the Max, Ultra and Team plans. So if you subscribe to Max as an individual and also want to build something against the Claude API, you have credits for it each month through your plan.